Yuki, a pixel artist, has a folder of animations for her Claude desk pet and needs to tell the device which clip goes with which mood and which colors to use.

For Anthropic's claude-desktop-buddy device, she builds a character pack: a folder with `manifest.json` and 96px-wide GIFs, under 1.8MB in total. The manifest has a `name`, a `colors` object of five hex values, and a `states` object mapping the seven states to GIF files:

```json
{
  "name": "bufo",
  "colors": {
    "body": "#6B8E23",
    "bg": "#000000",
    "text": "#FFFFFF",
    "textDim": "#808080",
    "ink": "#000000"
  },
  "states": {
    "sleep": "sleep.gif",
    "idle": ["idle_0.gif", "idle_1.gif", "idle_2.gif"],
    "busy": "busy.gif",
    "attention": "attention.gif",
    "celebrate": "celebrate.gif",
    "dizzy": "dizzy.gif",
    "heart": "heart.gif"
  }
}
```

The repository's `characters/bufo/` folder is a working example she can compare against her own.